Advertising that returns less than 1.5x its spend is rated red by default, a return between 1.5x and 3x is yellow, and reaching 3x makes it green. A second check follows the direction of cost per lead: an increase above 25% is red, an increase of 0% to 25% is yellow, and a steady or declining cost is green. Together these adjustable defaults form the campaign return view of growth-pulse, a skill in Anthropic's small-business plugin.